`/plugin-dev:create-plugin`, the plugin-dev command that guides the creation of a Claude Code plugin, anticipates a user who defers on design questions. In Phase 3 (Detailed Design & Clarifying Questions), Claude presents questions about each planned component, and the user may reply "whatever you think is best". The command's instruction for that case has two parts: Claude provides specific recommendations, and it gets explicit confirmation from the user.